Tomás leads a mobile app team that has just finished a rough release. He keeps opening a blank document to write the follow-up plan and closing it again, because he doesn't yet know what the sections should be.

Claude Whiteboards, a shared board in beta on Pro, Max, Ultra, Team, and Enterprise plans, is meant for this stage. A board is useful before you know what the final version should be, for example when running a retro, planning a launch, or laying out the options for a decision. Tomás and his team can put their thoughts on the board, let Claude draw them as groups and flows, and rearrange them until the shape is clear.

Once the structure is settled, he asks Claude to turn the board into a doc or deck. A request such as "Turn this board into a project plan" does it.